A Claude Code job in a GitLab pipeline needs project credentials to perform GitLab API operations. If the team chooses a Project Access Token for this, the token must have `api` scope and belongs in a masked variable called `GITLAB_ACCESS_TOKEN`. Creating such a token is optional, since the beta integration Claude Code for GitLab CI/CD uses `CI_JOB_TOKEN` by default.